**Support thread: "The grader reported back, so where is my spreadsheet?"**

*Question.* I use Claude Managed Agents (beta) with an outcome, a rubric-graded task, that asks for an .xlsx model. My TypeScript client stops reading at the first `span.outcome_evaluation_end` event and looks in that event for the file. It isn't there. Is there an outcome-specific download endpoint?

*Answer.* No. Outcome artifacts come back the way files from any other session do, through session outputs. The agent saves its deliverables under `/mnt/session/outputs/`, and you retrieve them with the Files API, using the session's ID as `scope_id`. The evaluation event carries the verdict, an explanation and usage.

*Question.* I listed files with `scope_id` right after that event. Is that the right moment?

*Answer.* It may be too early. Fetch once the session is idle. An evaluation-end event alone doesn't tell you that: on `needs_revision` the agent starts another iteration, and on `max_iterations_reached` it may run one final revision first. Replace your exit check with the standard idle gate:

```ts
event.type === 'session.status_idle' && event.stop_reason?.type !== 'requires_action'
```

The second clause keeps you in the loop when the session is only waiting on your client.

*Question.* Anything special about the list call?

*Answer.* Yes. `files.list` needs the `managed-agents-2026-04-01` header for `scope_id`. The SDK sets that header automatically on `client.beta.sessions.*` calls, but `files.list` is not one of those, so confirm that the header is on that request.

*Question.* We plan to move to a self-hosted sandbox next quarter. Same steps?

*Answer.* Not for the files. Self-hosted sandboxes have no `/mnt/session/outputs/` directory, so this output path is unavailable there.